Two parts of an 8D report depend on a real-world outcome and a human signature, so a draft cannot complete them. D6 and D8 therefore remain structured placeholders with nothing filled in, while the other six disciplines, D1, D2, D3, D4, D5 and D7, are populated from the evidence. This is how step 6 works in `inspection-to-capa`, a skill in the Claude for Manufacturing plugin.